**Q: I need to create the results file for the cwc-long-running-agents verify gate and I'm staring at a blank editor. What's the simplest thing to put in it?**

The README of the Claude Code config in anthropics/cwc-long-running-agents offers this minimal starting point:

```json
{ "feature-1": { "passes": false }, "feature-2": { "passes": false } }
```

Each feature gets an entry, and each entry starts as failing with `"passes": false`. The names `feature-1` and `feature-2` are placeholders for your own features. The file is called `test-results.json` by default. This shape is only an example: the verify gate hook, `verify-gate.sh`, accepts any shape and only cares that the file exists and that the agent opened evidence before touching it.